**AI review and approval-gate hooks compared**

The Deploy stage of Anthropic's AI-native SDLC playbook (August 21, 2026) includes two plays that keep a person in charge of what ships: Claude in the pull request (PR) review loop, and hooks used as approval gates. A hook is a script that runs ahead of an action by Claude and can allow it, block it, or ask, which holds the action until a specific person approves.

| | AI in the PR review loop | Hooks as approval gates |
|---|---|---|
| Where it applies | Pull requests | Wherever Claude acts |
| Human role | Approves through branch protection, informed by the findings | Approves when the hook asks, as release gating requires |
| Record | PR history of findings, fixes, ratings and approvals | OpenTelemetry export of each decision, with a timestamp and an allow or block verdict |
| Leading indicator | Time to first review, and the share of review comments resolved with no human touching the branch | Time spent waiting on each gate |
| Lagging indicator | Defects and vulnerabilities caught before merge versus those escaping to production | Gate violations reaching production, before and after hooks, from the incident tracker |

On the review side, the playbook's governance argument is separation of duties. The agent that wrote a change cannot approve it, and because everything is logged on the PR, the PR serves as the audit record. The playbook expects time to first review to drop to minutes.

Hooks reach further than the Deploy stage. The release gate is the clearest case, but the playbook also cites blocking edits to migrations and infra without a change ticket in the Build stage, and preventing the agent from editing test files during a fix task in the Test stage. Since every hook decision is timestamped, the wait can be seen gate by gate.